**Decision guide: seeing cost basis inventory lots in TRES Finance**

The tres-cost-basis skill in the TRES Finance plugin for Claude Code describes several routes to inventory lot data, and the right one depends on the need.

**You want lots in a file.** Export a report, passing its type as `exportFormat`. `COST_BASIS_STACK_PER_ACCOUNT` groups lots by wallet, `COST_BASIS_STACK_PER_ASSET` groups them by asset, and `COST_BASIS_INVENTORY` gives full inventory detail. Related types are `COST_BASIS_ROLL_FORWARD`, a period-over-period roll forward, and `REEVALUATION`, which holds reevaluation records.

**You want the raw queue.** An `assetRunningQueueFifo` field does exist on `FifoCostBasisQuery`, but it returns large JSON blobs. The skill says queue data is best read in the TRES dashboard or in either of the two stack reports.

**You need the complete queue for one transaction.** TRES trims old lots by default to reduce storage. Full inventory saving is toggled with this mutation:

```graphql
mutation SetFullCostBasisInventoryConfiguration(
  $subTransactionId: ID,
  $enableFullInventory: Boolean
) {
  setFullCostBasisInventoryConfiguration(
    subTransactionId: $subTransactionId,
    enableFullInventory: $enableFullInventory
  ) {
    success
  }
}
```

Expect side effects: the affected asset's existing cost basis records are deleted, and a recalculation starts automatically.

**Your question is outside the API.** Five backend features are not exposed through the MCP GraphQL API: the per-wallet reallocation flow, raw inventory queue details, short position / loan queue management, calculation internals, and internal transfer cost basis mapping. For these, the skill has Claude point the user to the TRES Finance dashboard or suggest exporting the relevant report for offline analysis.